A fintech startup's release pipeline publishes new versions of an internal plugin to its Claude Enterprise organization. Uploading works. Then the developer adds a step that reads the existing plugins and their settings before each upload, and finds that the pipeline's key isn't permitted to do it.

The key was created with `write:plugins` alone. On an Enterprise Admin API key, write and delete scopes don't cover read endpoints, with `write:ip_allowlist` as the single exception. Permission to change something doesn't bring permission to look at it.

The pipeline needs both halves of the Plugins API pair: `write:plugins` to upload plugins and versions and choose which version members are served, and `read:plugins` to read plugins and their settings and download plugin files. The same rule applies elsewhere, so a key that changes roles with `write:members` needs `read:members` to list members.